# Runbook: the session says `running`, but no thread is working

**Scope:** Claude Managed Agents (beta, header `managed-agents-2026-04-01`), sessions that use dynamic workflows.

**Background.** Each agent in a multiagent session works in its own session thread, and the session's `status` field rolls up the activity of all of them. One `running` thread is enough to make the session `running`. The session is `idle` when no thread is working and a thread waits on your client.

**Step 1: look for working threads.** Add a status filter to the thread list request:

```
?statuses[]=running
```

Repeating the parameter widens the filter, as in `?statuses[]=running&statuses[]=idle`. With no `statuses[]` parameter, threads of every status come back.

**Step 2: if the result is empty, check for a workflow run.** A running workflow run can hold the session at `running` even while none of that run's threads is working. List the threads again without a filter and read `workflow_run_id` on each one. The field is `null` everywhere except on a run's threads. The unfiltered list also contains the primary thread, which you can recognize by its `null` `parent_thread_id`.

**Step 3: do not send an interrupt to end the run.** In a session with dynamic workflows:

- A `user.interrupt` event ends no workflow run.
- An interrupt whose `session_thread_id` names a run's thread stops nothing.
- An interrupt does close pending tool calls on other child threads, but you should not depend on it to close those of a run's thread.

An interrupt sent here can cut off tool calls on ordinary subagent threads while the run remains open.